**List of Anthropic Terraform resources that call the Admin API**

Nine organization resources in the Anthropic Terraform provider call the Admin API:

- Workspaces and members: `anthropic_workspace`, `anthropic_workspace_member`
- Service accounts: `anthropic_service_account`, `anthropic_workspace_service_account`
- Federation: `anthropic_federation_issuer`, `anthropic_federation_rule`, `anthropic_federation_rule_workspace`
- Encryption keys: `anthropic_external_key`
- OpenTelemetry destinations: `anthropic_telemetry_destination`

They don't span the whole Admin API. Developer API keys, invites and usage reports are examples of the remainder, which you reach by calling the Admin API directly.